**Worked example: planning an image request for property assessments with the Claude API**

An insurer wants Claude to assess fire risk for homes from satellite images rather than dispatch an inspector to every address. Claude will look for branches that overhang the residence, close-packed trees near it, and access routes that would be difficult for emergency services. The developer answers four planning questions first.

**How many tokens does one image count as?** The Claude API derives the count from the dimensions, with tokens = ⌈width / 28⌉ × ⌈height / 28⌉, and each quotient is rounded up separately. Suppose the satellite images are 1500px wide and 1000px high.

- Width: 1500 / 28 is about 53.6, which rounds up to 54.
- Height: 1000 / 28 is about 35.7, which rounds up to 36.
- Total: 54 × 36 = 1,944 tokens per image.

Ten such images count as 19,440 tokens.

**How many images fit in one request?** The cap is 600, counted across all the messages of the request. If the chosen model has a 200k-token context window, the cap is 100 instead. On such a model, 250 images need at least three requests.

**How does an image reach Claude?** There are two options: the message can include the image as base64-encoded data, or it can give a URL to the image.

**What comes back?** The exchange follows the same pattern as a text-only conversation. The insurer's server sends a user message made of image blocks and text blocks, and Claude's response is a text block with the analysis.